An engineering consultancy is building an archive browser for work its staff did in Claude Enterprise. At present employees paste conversations into a shared drive by hand, and attachments go missing.

The Compliance API can supply this material through a Compliance Access Key that has the scope `read:compliance_user_data`. That scope reads:

- user chats and messages
- files and projects
- session metadata and transcripts
- organization users and user preferences
- group members

An owner selects it when creating the key in claude.ai. The reach is broad: every chat, file, project and transcript in each organization the key covers.

One detail takes a second scope. Security posture is the current results of most of an organization's security controls, and it includes attestations. To see who made an attestation, given as a user ID where the endpoint returns it, the key needs `read:compliance_org_data` as well.